**Once a caller is allowed to create a session, can't it do whatever it likes inside that session? Asking about Claude Models on Google Cloud (Anthropic managed).**

Not on the strength of that permission. Google Cloud IAM checks each route separately, and `sessions.create` authorizes only `POST /v1/sessions`. These later calls need `sessions.update`:

```
POST   /v1/sessions/{session_id}
POST   /v1/sessions/{session_id}/events
POST   /v1/sessions/{session_id}/resources
POST   /v1/sessions/{session_id}/resources/{resource_id}
DELETE /v1/sessions/{session_id}/resources/{resource_id}
```

In order, they update the session, send it events, and add, change or remove its resources. With the predefined roles, the two permissions travel together: `roles/claude.user` (User) and `roles/claude.admin` (Admin) hold both, and `roles/claude.viewer` (Viewer) holds neither, so a Viewer's attempt ends in an HTTP 403 error.